`/ramp` is the onboarding walkthrough for students in the legal-clinic plugin of Anthropic's claude-for-legal repository, and one of its verification habits is "Check jurisdiction-specific details." The skill explains that the plugin knows the clinic's state from setup, but that local court quirks change. Students are therefore told to double-check such details against current local rules.